**Q: Finance loves what prompt caching saves us on the Claude API. Can I quote a similar percentage as the speedup in my performance review doc?**

No, dollars saved and seconds saved are separate quantities. With a short prompt, caching can cut cost substantially while the time it removes is too small to detect. A figure in seconds has to come from timing the cached and uncached setups side by side in one run.

Caching pays off in latency when a long prompt gets read again on every call. For that workload it is the first lever. The second is reducing input tokens by trimming or deferring whatever the task doesn't use. If your measured difference falls inside the run-to-run noise, report "can't tell" instead of a percentage.